**"Sprint contracts" in cwc-long-running-agents: what are they?**

A sprint contract is a per-feature agreement about what "done" means. The builder, the agent writing the feature, and the evaluator, the separate subagent that grades it, settle on that definition and write it to a file the hook enforces. The anthropics/cwc-long-running-agents README lists this under "Going further," its table of next-layer patterns. For detail it refers to two parts of Anthropic's article Harness Design for Long-Running Application Development (Mar 2026): "The architecture" and "Removing the sprint construct."